For a voice ordering kiosk that uses Claude, the developer cares mostly about speed and cost, and she keeps her grading rules in a separate note that reviewers never find. She wants the eval report to surface fewer runtime numbers and to carry the rules with it.

Two optional fields in the hillclimb `state.json` (schema v2), the input to the `report.html` renderer, cover this. `perf_fields` is a `PerfField[]` array naming the runtime fields to surface. Without it, the renderer uses the default set: `cost_usd`, `in_tokens`, `out_tokens`, `web_searches`, `tool_calls` and `latency_s`. `metrics_md` is a string holding a free-text rubric in markdown. Her excerpt could read:

```json
{
  "perf_fields": [{ "id": "latency_s" }, { "id": "cost_usd" }],
  "metrics_md": "**Correct**: the order matches what the customer said."
}
```

Each `PerfField` may also carry a `label` and a `unit`.